**Q: Slack seems to have dropped the Claude app's authorization for our workspace. My usual fix for broken apps is to remove them and add them back fresh. Same thing here?**

Skip the removal step. With Claude Tag (Claude in Slack), uninstalling the app deletes the workspace's Claude data, so a clean remove-and-reinstall costs you something that a plain reinstall doesn't. Restore the lost authorization by installing the Claude app again on top of the install that's already there. A Slack workspace admin does this from Claude for Slack at https://claude.com/claude-for-slack by selecting **Add to Slack** and approving Slack's consent screen, leaving the current app in place the whole time.